To see which encryption keys and storage buckets a user profile has for Claude on Google Cloud's Agent Platform, and what state each region is in, send a GET request to the Claude API with the profile's `uprof_...` ID in place of `user_profile_id`. The path is `/v1/user_profiles/{user_profile_id}/providers/google/data_controls`, and the operation is called Get Google-Managed Data Controls. Because it is still in beta, the call has to carry `google-managed-data-controls-2026-09-01` in `anthropic-beta`.